**Claude's image checks and repeated blocks**

Claude's automated image checks, which apply to Claude Opus 5.6 and Claude Sonnet 5.6 on individual and Team plans, stop a response when they flag an image. They can block a user a second time, even after the user has edited the message and retried. In that case an earlier image in the conversation may be the cause. The suggested step is to start a new chat without that image.